**Q: Is it right that the person leading business AI at Rakuten liked Claude Fable 5 mainly because it caught its own errors overnight?**

Yes, self-checking was central to his praise. Yusuke Kaji, Rakuten's General Manager of AI for Business, said in a July 2026 Anthropic article that his team loved Claude Fable 5's "capability for self-reflection and self-verification." He added: "Compared with previous models, it understands its mistake before I point it out at 2 a.m. or 3 a.m.—so that I can sleep." According to Kaji, Fable 5 changed the calculus for days-long agentic runs because it checked its own work as it went, far more often than any prior model.